# Design note: page types and collection paths for an organization inventory tool

An inventory tool built on the beta `client.beta.organization` namespace of the Anthropic Python SDK meets two page wrappers in `list` results, `SyncPage` and `SyncPageCursor`. The wrapper depends on the resource, so annotations have to be set per method. All five calls below are GET requests.

| Call | Path | Returns |
|---|---|---|
| `users.list(**params)` | /v1/organizations/users | `SyncPage[BetaOrganizationUser]` |
| `workspaces.list(**params)` | /v1/organizations/workspaces | `SyncPage[BetaWorkspace]` |
| `workspaces.members.list(workspace_id, **params)` | /v1/organizations/workspaces/{workspace_id}/members | `SyncPage[BetaWorkspaceMember]` |
| `external_storage.list(**params)` | /v1/organizations/external_storage | `SyncPageCursor[BetaExternalStorage]` |
| `service_accounts.workspaces.list(service_account_id, **params)` | /v1/organizations/service_accounts/{service_account_id}/workspaces | `SyncPageCursor[BetaServiceAccountWorkspaceMember]` |

## Writing to the same paths

Four of these collection paths also accept POST, returning one item of the listed type. `workspaces.create(**params)` yields a `BetaWorkspace`, and `external_storage.create(**params)` yields a `BetaExternalStorage`. The two membership collections call the method `add`: `workspaces.members.add(workspace_id, **params)` puts a user in a workspace and returns `BetaWorkspaceMember`, while `service_accounts.workspaces.add(service_account_id, **params)` returns `BetaServiceAccountWorkspaceMember`.

## Single records

Appending an ID gives the path for one record. Users ({user_id}), workspaces ({workspace_id}) and external storage ({external_storage_id}) each offer `retrieve` over GET and `update` with `**params` over POST, returning `BetaOrganizationUser`, `BetaWorkspace` and `BetaExternalStorage` respectively.

The `service_accounts.workspaces` resource has one further method, `remove(workspace_id, *, service_account_id)`. It sends DELETE /v1/organizations/service_accounts/{service_account_id}/workspaces/{workspace_id} and returns `WorkspaceRemoveResponse`.